After a Claude Managed Agents agent has run a number of sessions, a developer may want a reorganized version of its memory store, the text documents that carry information from one session to the next. A job exists for this: it reads that store along with past session transcripts, then writes a new store. The job is called a dream, and the feature is named Dreams.